Diffing the rendered prompt bytes of two requests is the step to take when Claude's prompt cache never serves a token to repeated calls that ought to begin identically. The evidence shows up in the Claude API response, where `cache_read_input_tokens` in the `usage` object reads zero each time. That pattern means the prefixes only look the same and some input differs between calls. The cause is called a silent invalidator, and the byte comparison reveals it.